# How to Write an Action Handler That Fetches, Analyzes and Labels an Email

The email-agent demo in anthropics/claude-agent-sdk-demos lets users run actions, which are one-click operations defined by TypeScript templates. A good model to copy is "Forward Bug Reports to Engineering" from the demo's Actions Specification (v2). Its id is `forward_bugs_to_engineering`, its icon is 🐛, and it lives in `agent/custom_scripts/actions/forward-bugs-to-engineering.ts`. The template sends customer bug reports on to engineers with a priority and steps to reproduce. The `context` object below is the `ActionContext` passed to the handler.

1. **Load the email and guard against a miss.** One message is retrieved by ID, and the handler returns early if none comes back.

```typescript
const email = await context.emailAPI.getEmailById(emailId);
if (!email) {
  return { success: false, message: "Bug report email not found" };
}
```

2. **Ask for an AI analysis.** Put `email.from_address`, `email.subject` and `email.body_text` into the prompt. The example asks what steps reproduce the bug, what was expected, what actually happened, which browser, OS and version the user has, and which error messages or screenshots are mentioned.

```typescript
const analysis = await context.callAgent<string>({
  prompt: analysisPrompt,
  maxTokens: 1000
});
```

3. **Send the forward, then mark the original.** The label is applied after `context.sendEmail` completes.

```typescript
await context.addLabel(emailId, "FORWARDED_TO_ENG");
```

4. **Return a result.** The success value is an `ActionResult` whose message states the priority and whose `data` records the priority, the feature and the person who reported the bug.

```typescript
return {
  success: true,
  message: `Bug report forwarded to engineering team with ${priority} priority`,
  data: {
    priority,
    affectedFeature,
    originalSender: email.from_address
  }
};
```

Note that `originalSender` comes from the fetched email, whereas `priority` and `affectedFeature` come from the action's parameters.